A client has asked his advisor how the new mix of investments will do over the coming years, and the advisor hopes that comparing the current and proposed portfolios will answer him. The portfolio-rebalance-review skill in Anthropic's Claude for Financial Advisors plugin lists forecasts as out of scope.

Its rule reads: "A performance comparison says how a proposed allocation would have behaved over a period that has already happened; it never says how it will behave." The comparison looks backward only, so the advisor can learn how the proposed allocation would have behaved in a past period, and nothing about future results.

The same limit applies to the wealth projection that the skill can offer as a further read. That projection shows percentile bands simulated from forward assumptions, and the skill has it labeled as a hypothetical range, never as a forecast or a plan result.